**What a hand-written MCP App bridge drops**

Requests travel from the host to an MCP App widget as well as the other way, and a minimal `postMessage` bridge that a developer writes without the SDK's `App` class discards them silently. Two examples are the host's check that the widget is alive and the host's request to clean up ahead of unmounting. Neither omission costs anything on claude.ai on the web or on Claude iOS. The liveness check is named `ping`, and the cleanup request is named `ui/resource-teardown`.